**File uploads, skill versions, batch jobs: how does CloudTrail label them?** I'm building a table of our Claude Platform on AWS activity and need a category for each row.

All three go in the Data event column. AWS CloudTrail puts each IAM action in the `aws-external-anthropic` namespace into one of two classes. Data events are the high-volume, data-plane operations, and Management events are the control-plane operations. On Claude Platform on AWS, the Data event class holds the inference, batch, model, file, skill, user profile, and usage and cost actions. That means `CreateFile`, `UpdateSkill` and `CreateBatchInference` are labeled the same way as `CreateInference`, and so are `ListModels` and `GetUserProfile`.